`SKILL.md` is the required file in a custom Claude Code skill directory under `.claude/skills/`, and it holds the skill's main instructions. The claude-automation-recommender skills reference, in the claude-code-setup plugin, shows a sample skill named my-skill that also bundles a template to apply, a script to run and a folder of reference examples:

```
.claude/skills/my-skill/SKILL.md
.claude/skills/my-skill/template.yaml
.claude/skills/my-skill/scripts/validate.sh
.claude/skills/my-skill/examples/
```